**Broad frontier access without waste at Block**

Fixing a README typo with Claude Fable 5 was Bradley Axen's example, in October 2026, of resources very badly spent. The risk existed because everyone in a technical role at Block had full access to the most frontier models, a policy tied to the company's strategy of working at the edge of what's possible. Axen, Block's Head of AI Capabilities, said better systems were needed for suggesting a model for a given task, so Block had been building an auto-selector to help employees decide which model to use, and when.